`EACCES: permission denied` could be reported on an npm installation of Claude Code when the background service, which background sessions need in order to open or be dispatched, failed to start while this command was replacing the binary:

```bash
npm install -g @anthropic-ai/claude-code
```

Version 2.1.246 added a wait of up to ten seconds for the install to finish, plus a retry, before reporting the error. Later, v2.1.257 extended waiting to up to two minutes when a session is opened or dispatched while another Claude Code process is downloading an npm update.